**Q: My understanding is that Claude Code's auto mode always refuses an action when its safety check can't run. Is that how 2.1.339 behaves?**

No. Claude Code 2.1.339 changed auto mode so that, when its safety check can't run, it asks you in more cases instead of refusing. The questions cover actions and also new hosts that sandboxed commands try to reach. The change applies to more cases, which isn't a promise that it asks every time.

One question was dropped in the same release. Auto mode no longer asks its one-time question before its first read outside the working directories. To stop those reads, use the setting `permissions.blockReadsOutsideWorkingDirectories`, which still blocks them.